**Q: Our network team wants specifics before I try the mcp-tunnels plugin. What are the prerequisites, and which ports does it need?**

On the network side, the mcp-tunnels plugin needs outbound access to two destinations: `api.anthropic.com:443`, and the tunnel edge on port 7844 TCP/UDP. No inbound ports are opened. On the machine that will run the stack, you need Docker and Docker Compose, along with OpenSSL 1.1.1 or newer. There is also an account requirement: your Claude Console role must be one that can manage MCP tunnels, and the tunnel is created and its CA registered in the Console.